**If I turn effort up, will my users get much longer replies from Claude?**

Not necessarily. Effort sets how many tokens Claude spends on a response in the Claude API, and those extra tokens can go into thinking. In Anthropic's comparison of all five levels on Claude Opus 5.5, over three runs, the reply that a user would see held at about 400–480 tokens from `low` through `max`. The prompt asked for a recommendation in under 200 words, and that instruction fixed the length.

What moved was thinking: 14–16 tokens at `low` against 2,958–6,427 at `max`. With that prompt on Claude Opus 5.5, the gap between levels came from thinking tokens.